A threat-briefing product at a verified organization uses Claude Mythos 5.1 to draft weekly summaries. An analyst asks about an event from August 2026, reasoning that a model released on September 1, 2026 should know about it.

The release date doesn't mark the edge of the model's knowledge. Claude Mythos 5.1 has a reliable knowledge cutoff of June 2026. That term means the date through which a model's knowledge is most extensive and reliable. Its training data cutoff is also June 2026.

August 2026 falls after both dates, so the developer should supply recent advisories as input within the model's 1M-token context window. For comparison, Claude Opus 5.6 and Claude Sonnet 5.6 have a reliable knowledge cutoff of October 2026. Claude Mythos 5.1 is limited to organizations verified through Anthropic's verification programs.